Anyone who needs today's authoritative Model Context Protocol (MCP) requirements should turn to the current MCP specification and its changelog. The reason is that a document preserved as a record of an accepted design leaves out whatever changed in the protocol afterward. This applies to "Shared Communication Practices/Guidelines," the SEP numbered 994 and dated 2025-07-17, which reached Final status and now stands as a historical record.